Employees at a recruiting firm tell Daniel, who manages their Claude organization from a browser, that they can't find anything for Salesforce to install in Claude Desktop. He hasn't yet added the catalog that the Salesforce plugin comes from.

That catalog is the Salesforce plugin marketplace, and he can add it in the Enterprise Admin Console:

1. Go to claude.ai → **Organization settings**.
2. Under **Desktop 3P**, open the **Plugins** page.
3. Under **Plugin marketplaces**, click **Add**, then pick **Salesforce** under **From partners**.
4. Check that **Ref** in the new entry reads `claude-prod-ga`.
5. Leave **Installation** empty and click **Save changes**.

The marketplace then stays **available**, and each recruiter installs the plugin once. Daniel still has to add the managed MCP server entry named `salesforce`, since without it users get the plugin's skills but not its Salesforce tools.